`agentpolicy`, the command-line tool in the `openshell-policy/` demo of anthropics/claude-quickstarts, refuses to run without a configuration. Any of its commands exits with status 2 and prints `no config at ...` in that case. Running on defaults would have it read and write a ledger that no dispatcher uses. There are two ways to give it a configuration: run it from the `openshell-policy/` directory, or set `AGENTPOLICY_CONFIG`. The demo's make targets set that variable to this path:

```
state/demo/agentpolicy.yaml
```